Confirming that a fix worked is Claude's task in Anthropic's On-Call Kit: it polls the affected metrics until they return to baseline and then posts a confirmation, a step called "watch it land". Choosing and deploying the mitigation, or approving a gated action, belongs to a human, who first cross-examines Claude's proposal. For teams with feature flags, that proposal can specify which flag, what percentage steps, how long to hold at each and which one metric aborts the rollout. This is the canary ramp plan, and a person runs it, since the kit itself never touches a flag.